A florist's ordering assistant lets Claude find tools on demand. On the sprint board sits a ticket: "when a lookup returns a tool name, fetch its schema and paste it into the chat so Claude knows the arguments."

The ticket can be closed without code. The app calls `claude-opus-5-6` with the Python SDK and uses the tool search tool on the Claude API. Search results contain `tool_reference` blocks, small pointers like this one:

```json
{ "type": "tool_reference", "tool_name": "get_weather" }
```

The API turns each pointer into the full tool definition automatically, before Claude is shown it. Developers never perform that expansion.

One condition applies: the `tools` parameter must include every matching definition. The florist's delivery, bouquet and weather tools all stay in that array in full, including those marked `defer_loading: true` so that they load only once discovered.